**Q: We run many accounts under AWS Organizations and want Claude Code on Bedrock in all of them. Do I really have to fill out the Anthropic use case form in every account?**

You don't. The use case form, which must be submitted before an Anthropic model is first invoked on Amazon Bedrock, is normally done once per AWS account. With AWS Organizations you can instead submit it a single time from the management account by calling the `PutUseCaseForModelAccess` API.

The identity making that call needs the `bedrock:PutUseCaseForModelAccess` IAM permission. Approval then extends to child accounts automatically, so no separate submission is needed in each one.